**Q: User message, then my system-role note, then a second user message, all in one request. Valid order?**

No. In the Claude API, a mid-conversation `role: "system"` message has only two valid positions with respect to what comes next: it is the final entry of the `messages` array, or an `assistant` turn follows it. A user message directly after it fits neither.

In a running chat this works out naturally. The system message ends the array on the request where you introduce it, and on the next request the model's reply sits behind it:

```json
{"role": "user", "content": "..."},
{"role": "system", "content": "..."},
{"role": "assistant", "content": "..."},
{"role": "user", "content": "..."}
```

The feature depends on model and platform; Claude Sonnet 5.5 has it, Claude Sonnet 5 doesn't.